**Four minutes of tests without an open connection**

A test run takes 4 minutes, Claude has nothing else to do, and its latest response on the Messages API calls only `wait`. The application needs no long-lived request, because that response is already back. It simply sends nothing until the tests have a result, the user writes, or the time limit runs out, whichever happens first. In async tools, leaving the call unanswered like this is called holding the `wait` call.